**List Events, Send Events and Stream Events**

List Events, Send Events and Stream Events are the three session event endpoints of the Claude Managed Agents beta Sessions API. List Events and Send Events share one path and differ by method, with `GET` listing and `POST` sending. Stream Events uses `GET` on that path with `/stream` appended.

```
GET  /v1/sessions/{session_id}/events          List Events
POST /v1/sessions/{session_id}/events          Send Events
GET  /v1/sessions/{session_id}/events/stream   Stream Events
```